**From an idea or existing code to shipped features**

Someone holding only an idea for a new project and someone holding an existing codebase share a destination: shipped features. A plugin in the Claude plugin marketplace offers a workflow for both, organized in stages that lead from either starting point to that result. It is called Aqua, and the four letters of AQUA stand for AI-powered Quality & Unified Application Engineering.